**Finding out which license each bundled component uses**

Ravi is writing an internal wiki page on what his team's cluster runs, and he has been looking up licenses one package at a time on the web. For self-hosted Claude Managed Agents sandboxes, the information ships inside the two released images.

In the dispatcher image, `cma-dispatcher`, the folder `/usr/share/doc/cma-dispatcher` holds the license of the `sandboxes/` directory (Apache License 2.0). Its `third_party/` subfolder has the license of every Go module compiled into the binary.

In the sandbox image, `cma-sandbox`, `/usr/share/doc/cma-sandbox/THIRD_PARTY_NOTICES` lists every Alpine package with its license and says where the source of the GPL and LGPL ones is. Beside it, `licenses/` holds the text of each license named, and `ant/` holds the licenses of the `ant` CLI, of Go and of every module compiled into `ant`.